A project manager at a contract research organization finds that the summary at the front of a protocol describes two study arms, while the detailed design description later on describes three. She wonders how much the mismatch matters.

The NIH/FDA clinical protocol template in the clinical-trial-protocol skill of Anthropic's anthropics/healthcare repository treats design as central. Its Section 4.1, Overall Design, opens by saying that the scientific integrity of the trial and the credibility of its data depend substantially on the trial design. It then says the description of the design should be consistent with two earlier parts of the document: the Protocol Synopsis (section 1.1) and the Protocol Schema (section 1.2).

She places 4.1 beside sections 1.1 and 1.2, asks the investigators which arm count is correct, and revises until all three parts describe the same trial.